**Q: Code execution vs. the old Claude.ai analysis tool: what's different?**

By Anthropic's account in its November 5, 2025 update, code execution covers everything the analysis tool analyzed and adds more. The analysis tool, launched October 24, 2024, was a built-in Claude.ai feature for writing and running JavaScript. Anthropic says code execution can run all the same analysis, and it lists three further abilities. Code execution can generate downloadable files, with spreadsheets, CSVs and reports given as the examples. It can create visualizations. It can also handle complex multi-step workflows. The same update says the analysis tool is being replaced by these code execution capabilities.